**Why a status page suits tax prep output**

The summary an owner receives with a quarterly estimate or 1099 package works as a status page sitting over documents bound for the accountant. For that reason, an output preference of "best for skill" resolves to the visual artifact, the house-style HTML page that also serves as the default format. The skill making this choice is tax-season-organizer, found in the small-business plugin that Anthropic publishes in anthropics/knowledge-work-plugins.